**Strict tool use or structured outputs? I can't tell which one I want now that Claude Sonnet 5.5 won't take a forced `tool_choice`.**

Ask what has to conform: the tool's arguments or Claude's response.

Use **strict tool use** when you run a tool and need its inputs to match your schema. You turn it on with `strict: true` on the tool definition.

Use **structured outputs** when you want the response itself in a fixed JSON shape.

In both cases keep `tool_choice` at `auto` in the Messages API request, since Claude Sonnet 5.5 returns a 400 error for the forced types `any` and `tool`. Bear in mind that `auto` still lets Claude decide whether to call a tool at all, so a strict tool governs the inputs of a call and does not force one.